Claude for M365, which includes the Claude for PowerPoint add-in, offers a curated subset of Claude models: the ones that work best for Office tasks. Its model list can therefore be shorter than the one in Claude.ai. The organization's model access settings also apply, so a model appears only if the user's role permits it. For connections through Amazon Bedrock, Google Cloud Vertex AI, Microsoft Foundry, or an LLM gateway, the available models come from that platform and the admin's configuration instead of the Claude.ai model access settings.